A PHP endpoint that receives Managed Agents webhooks can check each request's signature and obtain a typed event in one step. The signature is tested against `ANTHROPIC_WEBHOOK_SIGNING_KEY`, and failure shows up as a thrown `Anthropic\Core\Exceptions\WebhookException` instead of a returned event. The Claude PHP SDK method that does this work is the beta call `$client->beta->webhooks->unwrap()`, which receives the request body and then the headers.

```php
use Anthropic\Core\Exceptions\WebhookException;

try {
    $event = $client->beta->webhooks->unwrap(
        file_get_contents('php://input'),
        getallheaders(),
    );
} catch (WebhookException $e) {
    echo "Webhook not verified\n";
}
```